The `programs` field of a Claude Platform user profile, the record for one end customer of a platform, has a key for each Anthropic program. Each key holds either `null` or an object. `null` means Anthropic has no status to report for that program, and all keys are `null` if Anthropic hasn't enabled programs for the platform's organization. An object has a `status` of `active` when the program applies to the profile, and `pending` or `rejected` otherwise.